Which workspace handles a call when an agent's sandbox presents a customer's OAuth access token from Claude Platform Linked billing (beta)? It is the one that you set as the OAuth app's default. Keep that in mind when cleaning up old workspaces or moving to another one, because all tokens in the default workspace are revoked if you archive it.